Allowlist mode means that a remote MCP server's tools are off by default and Claude gets only the ones an application singles out. In the Claude API's beta MCP connector, the default is the value `{"enabled": false}` given to `default_config`, which applies to every tool on the server:

```python
tools=[{
    "type": "mcp_toolset",
    "mcp_server_name": "example-mcp",
    "default_config": {"enabled": False},
}]
```

Overrides for individual tools go under their tool names in `configs`. Both fields are optional parts of the `mcp_toolset` entry, shown here in Python.